To have Claude API requests made under a service account's identity, use the Developer API key type called a service account key. The key's reach is either a single workspace or every workspace in which the account's role permits use of the API. The event that cuts such a key off is the archiving of its service account, not the departure of an individual person.